**Q: Tax season is coming, and every year I end up scrambling to work out what I gave and to whom. Can the Daffy plugin for Claude help me gather that?**

Daffy MCP, the Claude marketplace plugin for Daffy's donor-advised fund, shows your giving history inside Claude. You can pull up your donations by year or by charity, and you can review your contributions, which are the cash, stock or crypto you added to the fund. For tax time, the plugin can export a fund statement as a CSV file. The tools `list_donations`, `list_contributions` and `get_statement_csv` are among those it provides, and everything runs through your existing Daffy account.